**Q: I want a colleague to help me administer our Claude for Government organization. How do I make him an Owner, and how long until it kicks in?**

Go to the **Users** page in the organization admin portal, find his card, and pick Owner in the **Role** dropdown. The change applies immediately. Once promoted, he can open the admin portal as soon as he refreshes, and he can then manage the organization's users, seats and settings.

As an Owner, you can move people between User and Owner freely, but you can't change your own role or grant Primary Owner. If your directory provisions his account, be aware that provisioning can overwrite a role you set on this page.